**Timeline of an AI-Assisted Zoom Meeting**

The tasks in the Zoom plugin's AI Integration guide, part of Anthropic's knowledge-work-plugins repository, can be laid out in the order in which they happen. The route described uses RTMS, which provides real-time access to meeting media.

**Ahead of the meeting.** The developer configures an RTMS app in the Marketplace with the audio, video and transcript streams enabled, and prepares a webhook handler, which is how the application will obtain its connection details.

**When the stream starts.** A webhook arrives with the event `meeting.rtms_started`. In the guide's example, the handler reads `server_urls`, `stream_id` and `signature` from `req.body.payload`, points the AI pipeline at `server_urls[0]` along with the stream ID and signature, and returns HTTP 200.

**While people talk.** Transcript segments go to OpenAI's `gpt-4` with `response_format: { type: 'json_object' }`, and the prompt asks for sentiment (positive, negative or neutral), confidence (0-1) and emotions. A class named `SentimentTracker` records each result in a timestamped history. When a result is negative with confidence above 0.8, the tracker emits an alert of type `negative_sentiment`. For action item extraction, the guide's latency target is under 5 seconds, with the transcript processed paragraph by paragraph.

**Once the meeting ends.** Summarization is recommended as post-meeting work. The example prompts `gpt-4` with the full transcript and asks for four things: key discussion points, decisions made, action items with owners, and follow-up needed. A separate example function asks `gpt-4` for action items alone, as a JSON array of `{task, owner, deadline}`.